A translator's project coordinator has a folder of XML files containing all the finished revisions, but the client expects a single Word file. The folder exists because the docx skill in the resume-generator demo (anthropics/claude-agent-sdk-demos) unpacks a .docx, which is essentially a ZIP archive of XML files and other resources, in order to write tracked changes into it.

Step 5 of the skill's tracked changes workflow reverses the unpacking. After all batches of changes are complete, Claude converts the unpacked directory back to .docx:

```bash
python ooxml/scripts/pack.py unpacked reviewed-document.docx
```

The first argument, `unpacked`, is the input directory, and the second, `reviewed-document.docx`, is the Word file to produce. Packing waits until the last batch is finished. One step still follows it, the final verification, which is a comprehensive check of the complete document.